In the RocketReach plugin for Claude Code and Cowork, enrich-person looks up one person's profile. The lookup can be made by name, email, phone, LinkedIn URL, NPI number, or name plus employer. As described in the Claude marketplace listing, enrich-person returns the person's profile and verified contact info, specifically emails and phones.